**Q: A Claude API reply gave me half an answer and then stopped with `stop_reason: "refusal"`. Can I show the user the half I got?**

No, discard it. A refusal means that a safety classifier declined the request, and any partial output in that response should be thrown away. In its place, display the `explanation` from `stop_details`, or your own wording. You need your own message as a backup in any case, since `explanation` can be `null`.

The order of your checks matters: read `stop_reason` before you touch `content`. Code that renders the content first can present a cut-off answer as though it were complete, and the HTTP 200 status gives no warning. After handling the refusal, you can retry the request on another model.